**Q: I figured Canopy's new-issue dialog lets you pick Epic as the issue type along with everything else. Does it?**

Not as specified. The Canopy build plan (`prompts/canopy/BUILD_PLAN.md` in Anthropic's archived repository anthropics/riv2025-long-horizon-coding-agent-demo) lists four options in the create-issue modal's type dropdown: Story, Bug, Task and Sub-task. Epic shows up in that form as a separate dropdown for linking.

The modal is 500px wide. Its summary input is required and auto-focused, and priority defaults to Medium. Next to the primary "Create" button are a "Create another" checkbox and a Cancel button. Cmd+Enter submits the form, and validation errors are shown inline.